**Onboarding note: choosing where to run Claude Code and what to do first**

A developer who has been given company access to Claude Code, Anthropic's AI coding agent, can pick among four places to use it. All four offer the same agent, so the choice can follow the tools the developer already prefers.

| Preference | Option |
| --- | --- |
| A desktop app | The Code tab in Claude Desktop |
| VS Code | The VS Code extension |
| A JetBrains editor | The JetBrains plugin |
| The command line | The terminal CLI |

Claude Desktop has Claude Code built in, and getting there takes three steps: download the app, sign in with the company account, and open the Code tab.

The suggested first action in a project is to run `/init` once. That command has Claude read the project and write a file named `CLAUDE.md` containing the build commands and conventions, which spares the developer from explaining those basics again.

After that, a starter prompt on the current repo can match whatever the developer needs that day. Someone with an unreliable test can say, "The test in [file] is flaky — figure out why and fix it." Someone learning unfamiliar code can ask, "Walk me through how [module] handles [X]." Someone about to push changes can try, "Look at my working diff and tell me what's risky before I push." The bracketed parts stand for real file, module and topic names.

For a longer introduction, new users can take the free one-hour course at https://anthropic.skilljar.com/claude-code-in-action.